# How a material contracts review runs under /diligence-issue-extraction

These steps follow the diligence-issue-extraction skill, part of the corporate-legal plugin in Anthropic's claude-for-legal repository, as it directs Claude through the contracts in a virtual data room (VDR).

1. **Check for a bulk handoff.** Before reading documents, look at `ai-tool-handoff`. A bulk category with a configured tool is handed off first.
2. **Inventory the VDR.** If a VDR MCP (Box, Intralinks or Datasite) is connected, pull the index. Map folders to the categories on the diligence request list, and record as gaps any categories with no VDR content, which need a follow-up request.
3. **Filter for materiality.** Use the thresholds in the practice CLAUDE.md or the deal's deal-context.md instead of reviewing everything. Sort contracts by stated value when the filename or metadata shows it, or by counterparty significance, then work down until the threshold is hit or the category runs out.
4. **Extract issues.** For each contract read, check for a change-of-control provision (triggered by this deal? consent required?), an assignment restriction, exclusivity or a non-compete, most-favored-nation (MFN) pricing constraints, termination rights tied to the deal, and unusual indemnities or liability exposure.
5. **State each finding** in exactly the template held in the practice CLAUDE.md. The skill's example:

```
Issue #N: [Title]
Category: [request list category]
Severity: [level per house scheme]
Documents: [VDR path + doc name]
Finding: [what the document says and why it matters]
Recommendation: [price adjustment / indemnity / consent required / rep & warranty / walk]
```

If the seed memo was written in bullets, the findings are written in bullets.

6. **Hand off consents** to the closing checklist.